**Strict tool inputs have two possible arrival patterns**

Strict tool inputs are the arguments that Claude produces for a tool marked with this setting, which guarantees schema validation on tool names and inputs:

```text
strict: true
```

When the Claude API streams such a call, the inputs may come one parameter at a time, or they may come all at once at the end of the call. Client code can encounter either pattern and should accept both.